The evidence standards in the audit-support skill of Anthropic's finance plugin name six kinds of sufficient evidence for SOX control testing. They are screenshots showing system-enforced controls, signed or initialed approval documents, email approvals with an identifiable approver and date, system audit logs showing who performed the action and when, re-performed calculations with matching results, and observation notes that give the date, location and observer.